Claude Fable 5.1 adds four features over Claude Fable 5: per-message `effort`, turn-scoped `clear_at` system messages, progress updates through `thinking.display: "updates"`, and content provenance. It also performs better in six areas. These are long-running agentic coding, knowledge work with documents, spreadsheets and slides, multistep research, vision, long-context retrieval and computer use. Its ID is `claude-fable-5-1`.